A new administrator of a Claude Enterprise organization finds a status script that prints one line, "HIPAA: on". She wants to know which products that line covers.

The Compliance API endpoint `GET /v1/compliance/organizations/{organization_id}/settings` reports HIPAA in three Booleans:

- `hipaa_compliance_enabled` (admin setting "HIPAA configuration") reports whether the organization has the HIPAA configuration. It is always included.
- `hipaa_claude_code_cowork_restrictions_enabled` reports whether the configuration also applies to Claude Code and Cowork in local mode.
- `hipaa_full_configuration_enabled` (admin setting "Unified HIPAA configuration") reports whether it also applies to unified Claude, Claude Code cloud sessions and other cloud features.

The second and third are reported for Claude Enterprise organizations. The third is false while zero data retention applies to Claude Code, which `claude_enterprise_claude_code_zero_data_retention_enabled` shows. She changes the script to print all three, each describing the arrangement at the organization level.